**Q: The MCP server I'm testing has a Server Card whose URL contains `{region}`, and it wants an API key header too. How do I supply those in the Inspector CLI?**

When the MCP Inspector CLI connects with `--server-card`, two flags provide the inputs that the card's remote declares. `--header "<name>: <value>"` fills a header the card leaves for you to fill, and header names match case-insensitively. `--card-var <key>=<value>` fills everything else: `{var}` templates in the URL, and variables inside a header whose value the card fixes. Repeat it once per variable.

```bash
mcp-inspector --cli --server-card https://example.com/mcp/server-card \
  --header "X-Api-Key: $API_KEY" --card-var region=eu --method tools/list
```

Here `--header` supplies the key and `--card-var region=eu` fills `{region}`.